**Troubleshooting: Claude Code applies a different managed source than expected**

*Symptom:* An administrator deployed a Claude Code policy, but developers' sessions follow another one.

*First step:* Run `/status` inside Claude Code on an affected machine. With `managedSourcesBehavior` at its default, `"first-wins"`, Claude Code picks a single managed source by rank and disregards lower-ranked ones, apart from the keys it reads from every admin source (the first three sources listed below). The output shows both the source it used and those it skipped. A machine using the file-based policy shows:

```text
Setting sources: Enterprise managed settings (file)
```

*Cause 1: a higher source outranks yours.* The priority order, from highest to lowest, is:

1. Remote settings: server-managed settings from claude.ai, or a Claude apps gateway
2. MDM or OS-level policy: the macOS plist or the HKLM registry key
3. `managed-settings.json` and `managed-settings.d/*.json`, merged together
4. The HKCU registry

Claude Code begins with the highest-ranked source that delivers a policy key, which is any key other than `wslInheritsWindowsSettings` and `managedSourcesBehavior`. A file can therefore lose to an MDM profile.

*Cause 2: the higher source was passed over.* Claude Code can fall to a lower-ranked source when every policy key in the higher one is invalid or set to `{}`. The same can happen when server-managed settings hold only keys that Claude Code doesn't recognize. Check the higher source for invalid values and misspelled key names.

*Cause 3: remote settings were skipped.* On machines with a provider or `ANTHROPIC_BASE_URL` configured, Claude Code may skip the remote source. Check the fetch outcome on one such machine to learn whether remote settings apply there.